**Is Claude Tag in Slack still a beta, and which plans include it?**

It is no longer in beta. Claude Tag in Slack went through a public beta and is now generally available, according to the Claude changelog. The announcement names two account types, Team and Enterprise, and the feature is available on both of those plans. Claude Tag is the Slack feature that lets people in a channel Claude has been added to tag Claude and hand it work. Being on a Team or Enterprise plan is one condition for using it. A Claude organization Owner also has to set it up before people in Slack can start tagging Claude.